**Input validation in the Retriever notebook**

The notebook version of the Python `Retriever` class, which coordinates hybrid search in Claude Academy's "Claude with Amazon Bedrock" course, validates its inputs. It raises errors in four cases: no indexes are supplied, the query text is not a string, `k` is not positive, or `k_rrf` is negative. The last three values are parameters of the class's search method:

```python
def search(self, query_text, k=1, k_rrf=60):
```